A project coordinator on a deal keeps getting asked who is chasing which document and how far along it is. The `dd-checklist` skill in the private-equity vertical plugin of Anthropic's anthropics/financial-services repository tracks each diligence item in a table with six columns: Item, Workstream, Priority, Status, Owner and Notes. Its example rows look like this:

| Item | Workstream | Priority | Status | Owner | Notes |
|---|---|---|---|---|---|
| QoE report | Financial | P0 | Pending | | |
| Customer interviews | Commercial | P0 | In Progress | | 3 of 10 complete |

QoE means quality of earnings. The status options that the skill defines run Not Started → Requested → Received → In Review → Complete → Red Flag. With these, the coordinator can tell a document that has only been requested from one that has arrived or is being reviewed, and the Owner column shows who is responsible.